The first keyword of a streaming statement shows which Anthropic Python SDK call a piece of Claude API code is using. A statement that begins with `for` and loops straight over the call's result, reading `event.type` on each item, is the raw form:

```python
for event in client.messages.create(
    model="claude-opus-5-6",
    max_tokens=64000,
    messages=[{"role": "user", "content": "Name three rivers"}],
    stream=True,
):
    print(event.type)
```

A statement that begins with `with` and binds a name through `as stream:` is opening a context manager, and that is the recommended helper, `client.messages.stream(...)`.